Having a bucket is not proof of Zero Data Retention (ZDR) for Claude Opus 5.6 on Claude Models on Google Cloud (Google managed); get confirmation from your Anthropic account team first. On that platform, and on Amazon Bedrock too, ZDR for Claude Opus 5.6 is something eligible customers can qualify for without owning a bucket. The model's data also might never be written to a customer bucket there, an exception to the usual behavior of Enterprise Frontier Safeguards (EFS), which is in beta.